A restaurant booking service passes Claude's function arguments straight into its reservation system. The developer has written patch-up code in case the arguments stray from the shape that the system expects. Strict tool use on the Claude API addresses this need: it makes Claude's tool calls follow the schema you wrote. It is enabled by adding `strict: true` to a custom tool definition, meaning a tool whose `input_schema` you define yourself. In a Python SDK request to Claude Opus 5.6 (`claude-opus-5-6`), this list goes in the `tools` parameter:

```python
tools = [
    {
        "name": "book_table",
        "description": "Reserve a table under a guest's name.",
        "strict": True,
        "input_schema": {
            "type": "object",
            "properties": {"guest_name": {"type": "string"}},
            "required": ["guest_name"],
        },
    }
]
```

The booking service still runs each call itself. It reads the `tool_use` block, makes the reservation, and sends back a `tool_result`.